**Decision guide: is this session worth an orchestration mode? (Claude API)**

Suppose you have built the orchestration mode from Anthropic's Python example for the Claude API, which runs on `claude-opus-5-6`, and a user opens a session. The mode is a switch that applies to the whole session, so the choice covers every substantive request that follows until you turn it off.

*What each position means.* With the mode on, the model aims for maximum thoroughness: it scouts a task itself and then, by default, spreads the work across parallel subagents through the orchestration tool, named Workflow. With the mode off, that tool remains available but returns to per-request opt-in.

*Turn it on when* completeness matters more than speed. The entry reminder, `MODE_ENTER`, asks for the most exhaustive, correct answer rather than the fastest one. A broad audit of a large codebase is the kind of job that fits.

*Leave it off when* the result would not repay the spend. One request can start many subagent conversations, so fan-out multiplies token usage.

*For a mixed session,* note the exceptions already written into `MODE_ENTER`. The model is told to work solo on conversational or trivial turns, and only on those. It is also told to size each workflow to the problem's natural decomposition, not to the maximum the tool allows. When the heavy work ends, `MODE_EXIT` announces that the mode is off and that the standard opt-in rule applies again.

*Check the ceilings before deciding.*

```python
MAX_CONCURRENT = 10
MAX_TOTAL_SUBTASKS = 2 if DOC_TEST_MODE else 200
```

In a normal run, a single Workflow call may queue up to 200 subtasks, while no more than 10 subagents run simultaneously. The two limits are separate so that a large backlog can be planned without being launched all at once. The PHP port runs sequentially and ignores `MAX_CONCURRENT`.